**Running one hook in PowerShell without enabling the tool**

A single command hook in Claude Code can execute in PowerShell even when Claude's PowerShell tool is off. That is possible because hooks launch PowerShell themselves, leaving the value of `CLAUDE_CODE_USE_POWERSHELL_TOOL` irrelevant. This differs from `defaultShell` and from `shell: powershell` in skill frontmatter, which both need the tool enabled. The setting to put on the hook is `"shell": "powershell"`.